**No root on the cloud workstation**

Tomás, a data scientist, has an ordinary account on a Linux cloud workstation. He wants Claude to edit his pipelines there, and he has drafted a ticket asking for root so that he can install the tooling.

The ticket is unnecessary. SSH remote sessions in Claude Desktop on third-party (3P), version 1.40609.0 or later, run the Claude Code engine on a machine reached over SSH. Claude Desktop places a remote server and the engine under `~/.claude/remote/` in the SSH user's home directory. On a Linux or macOS host, installing and starting them needs no `sudo`, and both run as the SSH user.

His administrator must first allow the workstation in `sshHostAllowlist`. Tomás then quits and reopens Claude Desktop, opens the environment picker in Code, and adds the host by entering its address, port, and an identity file.